**`ListAccountUsage` and `ListAccountCost`**

`ListAccountUsage` and `ListAccountCost` are the AWS IAM actions that authorize requests to the beta Usage and Cost Analytics API on Claude Platform on AWS. Both the usage endpoint and the cost endpoint are available there. Requests go to the Claude Platform on AWS base URL and use that platform's authentication, not an Admin API key. A single request sees only the workspaces in the AWS region of the endpoint it calls, so an organization-wide report needs a call to each region's endpoint.